# Telling "no label" from "couldn't look"

An architecture firm's internal tools team wants its upload gate to know whether a document carries a Microsoft Purview classification. Its first draft treats anything without labels as a parse error.

Claude Enterprise organizations can use Inference hooks, where Anthropic calls the organization's AI security server for an allow or deny verdict. With file checks (beta) on, covered uploads arrive as file frames, and `file.sensitivity_labels` reports Microsoft Purview sensitivity labels (MIP labels). Its `type` is `found`, `unreadable`, `not_applicable`, or `not_checked`.

`found` adds `labels`, holding 0 to 16 entries in no set order. An empty list is valid and means Anthropic found no label. Only `unreadable` and `not_checked` add `reason`.

```python
info = frame["file"]["sensitivity_labels"]
if info["type"] == "found":
    ids = {label["label_id"] for label in info["labels"] if label["type"] == "mip"}
elif info["type"] in ("unreadable", "not_checked"):
    reason = info["reason"]
```

Using a set avoids depending on position.